**Saving transcripts and reviewing hidden configuration first**

A team that wants to keep a Slack channel's Claude Tag transcripts has to export them in advance, and will find the channel identified in them by agent ID. The team should also open the channel in claude.ai, since items like its plugin list don't appear in the API and would still be deleted. Both steps precede channel removal in the beta Claude Tag API for Claude Enterprise organizations, an operation that has no undo.